**Where an individual limiter value is reported**

To find one specific limit for a Claude API workspace, such as `input_tokens_per_minute_cache_aware` or `requests_per_minute`, look for the object whose `type` matches that limiter type. The same object gives the workspace's number in `value`, the organization's number in `org_limit`, and the origin of the workspace's number in `source`. These four-field objects make up the `limits` array inside each WorkspaceRateLimit entry that List Workspace Rate Limits returns.